The Claude for Nonprofits plugin, a set of skills and connectors for Claude, helps nonprofit teams set up Claude with their organization's context and policies. This setup help is one of several jobs that the Claude changelog lists for the plugin, next to fundraising support and work in marketing, hiring, and board support.